At a ticketing company, Tomás maintains order-processing code that other teams wrote in Go and in Ruby, both using Temporal. One piece misbehaves, and he needs help tracking down the bug. He wonders whether one helper covers both languages.

The `temporal-developer` skill in the Temporal plugin for Claude lists both. The plugin's marketplace listing says the skill is for developing, debugging and managing Temporal applications across seven languages and platforms: Python, TypeScript, Go, Java, .NET, Ruby and Rust. It is meant for when the user is building workflows, activities or workers with a Temporal SDK, the software development kit used from application code.

Tomás adds the plugin through "Add to Claude" at claude.com/marketplace/plugins/temporal and describes the faulty code. His task is debugging a Temporal application, and Go and Ruby are both among the languages the listing names.